After turning on live display of tool arguments, a brewery's batch-logging assistant occasionally crashes with an unhandled rejection, even though its tool function never throws.

The tool sets `eager_input_streaming: true`, which streams its input as Claude generates it. With that setting, Anthropic's TypeScript SDK parses the input when the tool's content block closes, and bad input takes one of two paths. If it parses but fails the Zod schema of a `betaZodTool`, the beta tool runner never calls `run()` with it. If the JSON cannot be parsed at all, the runner's iteration rejects, which is the crash the brewery sees. Wrap the loops:

```typescript
try {
  for await (const messageStream of runner) {
    for await (const event of messageStream) {
      // display events
    }
  }
} catch (err) {
  if (err instanceof Anthropic.APIError) throw err;
  runner = client.beta.messages.toolRunner({ ...runner.params }); // iterate again, with a retry cap
}
```

The `tool_use` block never completed, so no `tool_use_id` exists to answer with an `is_error` result.